**If training exposure inflates benchmark scores, doesn't it inflate every Claude model equally? Then Anthropic's cost comparisons would still rank the models correctly for my workload.**

You can't count on it cancelling out. Many of the benchmarks behind Anthropic's cost-optimization measurements are public, so models might have seen the tasks during training. That exposure can raise scores and change costs by different amounts for different models, and also for different settings, so the gap between two configurations may itself be affected. Anthropic's advice is to treat the comparisons as a guide and then confirm them on your own tasks. If a chart suggests that a cheaper model or a lower effort level holds its accuracy, run that configuration on your workload before relying on it.